Gareth runs operations for a chain of bike rental shops. He wants to know how many rentals each shop handled last month. The records are in Couchbase, and he has never written a database query.

The `couchbase-natural-language-querying` skill in the Couchbase plugin for Claude is built for requests like his. According to its description in the Claude marketplace, it turns a plain-English data question into a read-only SQL++ query, SQL++ being the language of Couchbase queries. The query is grounded in three things from the live cluster: its schema, its sample data and its indexes. The skill then runs the query and returns the results.

With the plugin connected to the company's cluster, Gareth asks his question in ordinary English and gets the results back. Because the query is read-only, it retrieves the rental records without changing them.